The manual agentic loop on the Claude Messages API repeats while `stop_reason` is `tool_use` or `pause_turn` (also `compaction`, if you set `pause_after_compaction`) and executes tools only at `tool_use`. Each continuing turn's whole `response.content` is appended, which preserves its `tool_use` blocks. In this Python sketch, `run_tools` is your own function, and every `tool_result` it returns must carry the matching `tool_use_id`. Cap the `pause_turn` resumes in real code.

```python
while response.stop_reason in ("tool_use", "pause_turn"):
    messages.append({"role": "assistant", "content": response.content})
    if response.stop_reason == "tool_use":
        messages.append({"role": "user", "content": run_tools(response)})
    response = client.messages.create(
        model="claude-opus-5-6", max_tokens=16000, messages=messages, tools=tools
    )
```